The Code Review Plugin from Anthropic reports only those pull request issues whose confidence score is 80 or higher. Every issue its review agents find is rated on a 0-100 confidence scale, and anything below the 80 threshold is filtered out before the review is output. The purpose of the cutoff is to reduce false positives, meaning flagged issues that are not real problems.